A developer at a curriculum nonprofit is studying Anthropic's k12-lesson-differentiation skill, which adapts an existing K-12 lesson for three proficiency levels. He wants to know where Claude learns what a finished worksheet must contain, and in what order it reads its instructions before producing anything.

The skill, published in the anthropics/k12-teacher-skills repository, sets that order at the start of its output step. Claude first reads `references/output.md`, and it must read the file in full, because it holds the hard requirements for every document's content. Claude then reads `references/differentiation-json.md` and writes `differentiation.json`, the single file from which the teacher plan and the three tier documents are made. Both reference paths are relative to the folder containing the skill's SKILL.md, and the skill tells Claude to use absolute paths when opening them.